Somewhere among a recipe publisher's bulk allergen-labeling jobs is one bad request, and the developer is about to split the batch in half repeatedly to find it. The Claude API has already pointed to it. The 400 `invalid_request_error` follows this pattern:

```text
requests[{index}] (custom_id='{custom_id}'): The `fallbacks` parameter is not supported for batch requests.
```

The `{index}` and `{custom_id}` values in the message identify a request that sets `fallbacks`. That field configures server-side fallback, a beta feature that retries a refused request on another model, and batch requests don't support it. Because a request with the field gets the whole batch rejected, the developer should look up the named request, remove `fallbacks` from it and from any others that set it, and submit again. Refused batch requests are then handled by retrying them.